Covering for a colleague on leave, an employment lawyer inherits a commercial dispute and wants to know what a generated rundown will contain before he relies on it.

The `matter-briefing` skill of the litigation-legal plugin, in Anthropic's claude-for-legal repository, follows a template. Below the header fields, the body runs in this order:

1. One-paragraph summary of current posture, what is being done and why, naming the pivot fact if one is captured
2. What's changed recently
3. What's next: immediate deadline, upcoming milestones and decisions pending
4. Exposure
5. Internal owners: who is looped in, and whether anyone should be and isn't
6. Risk re-assessment check
7. Open questions
8. For the conversation

He runs `/matter-briefing` with the dispute's slug, its short name in the matter log. The eighth section appears only if he states a purpose, such as a call with outside counsel.